When a build fails, someone has to find the likely cause and decide whether the failure is flaky or real. A platform engineer can hand that read-only judgment to Claude Code by calling `claude -p` in a pipeline job, and the same approach covers flaky-test summaries and changelog drafts. Read-only jobs of this kind are where Anthropic's AI-native SDLC playbook says CI/CD integration should start. Its sample step has Claude read out/build.log and write three lines for the PR thread into triage.md:

```yaml
- name: Triage failed build
  if: failure()
  run: >
    claude -p "Read the build log at out/build.log. Identify the most
    likely cause, say whether the failure looks flaky or real, and write a
    three-line summary for the PR thread." >> triage.md
```